**Why re-adding `wait` does nothing**

A comic lettering tool lets artists switch on extra features mid-session. One feature arrives through a `tool_addition` block that defines a custom tool named `wait`, for holding a panel until approval. Soon the Messages API complains `must leave the wait tool available after its last message`, and appending a `tool_reference` to `wait` changes nothing.

The custom definition replaced the wait tool that async tools depend on, and any later reference to `wait` won't restore it while that definition stands. There are two ways out. Give the custom tool a new name, such as `hold_panel`, in every block that defines it, and rename its earlier calls in `messages`. Or, only if Claude never called the custom tool, delete the block; in that case the error message names this fix.